Managing a phone assistant and its account from Claude, as distinct from placing or reviewing individual calls, is handled by six tools in one marketplace plugin. Four carry the word assistant in their names: `get_assistant_stats`, `get_assistant_status`, `pause_assistant` and `resume_assistant`. The remaining two are `get_data_usage` and `list_numbers`. The assistant they relate to is the Popcorn Assistant, and the plugin offering them in the Claude marketplace is Popcorn.